**My Managed Agents agent is set to max effort. If I override the model for one session, the override merges with the agent's settings and keeps max, right?**

No, the two aren't merged. In Claude Managed Agents, a per-session `model` override (a `model` value supplied at session create that applies to that session only) replaces the agent's `model` object in full. The agent's own `effort` isn't carried over. An override without `effort` runs at the default effort level of the model that the override names.

To run the session at a specific level, put `effort` inside the override's `model` object:

```json
{"id": "claude-opus-5-6", "effort": "max"}
```

If the override were only `{"id": "claude-opus-5-6"}`, the session would use the default effort level of `claude-opus-5-6`, whatever level the agent stores.